Home-renovation estimates involve electrical, plumbing and carpentry work, so a contractor-software developer runs three separate agent sessions and copies text between them with glue code. Approvals for tool calls pop up in three places.

Claude Managed Agents (beta) coordinates multiple agents, subagents and threads itself. The configuration goes on the agent:

```
multiagent: {
  type: "multiagent_20261001",
  subagents: {...},
  workflows: {type: "enabled"}
}
```

The `workflows` setting lets the agent run many agents in phases as a background workflow run. It comes with a line in the system prompt that says when to start a run, so that line should be added together with the block. On the client side, two concepts appear: session threads and cross-posted tool confirmations. The `managed-agents-2026-04-01` beta header enables both Multiagent and Session Threads.